A mining-equipment supplier's developer tests the lock on Claude's Slack configuration by trying to attach an ordinary Bundle of parts-catalog plugins to a service channel by hand. The refusal convinces him that no person can grant that access manually.

His test missed a path. Claude Tag read-only mode doesn't cover channel rules, which apply a Bundle in many channels at once. A Bundle holds things such as instructions, repositories, plugins, credentials, and domains, and a person who sets a channel rule can still give Claude that Bundle's access in a channel while the mode is on. When the developer reviews what Claude can use in the service channels, he should look at channel rules as well as direct attachments. Read-only mode belongs to the Claude Tag API, a beta limited to Claude Enterprise organizations.